**Does the final thinking title mark the point where Claude finishes reasoning? I was going to switch my UI to "writing answer" once they stop.**

No. Thinking titles can end before the reasoning does, so silence after a title tells you neither that Claude is done nor that the request has stalled. Claude may still be thinking.

These titles are the short status lines that the Claude Messages API streams in beta, given `thinking.display` set to `"titles"` and the `thinking-display-titles-2026-12-01` header. If you want the interface to keep moving through the quiet stretch, add an estimated token count to the same stream. It lets you keep showing progress after the last title has arrived.